An operations director has approved building a small connector over his machine shop's ERP API and wants to know what could derail the schedule.

For Tier 3, the custom API wrapper, the access ladder in the Claude for Manufacturing plugin lists three things to check before committing:

1. **Whether the customer's license tier includes API access.** Some ERP vendors charge separately for it. Finding out late costs a week, and it is the single most common surprise at this tier.
2. **Rate limits**, compared against the data volume the skills actually need.
3. **Auth model and token lifetime.** A token expiring every 90 days needs a renewal path the customer knows about.

So before anyone commits to the build, the director's team confirms what their ERP licence covers, sets the vendor's limits against the expected volume, and learns how credentials expire and renew.